**Matching restriction messages in TypeScript: prefix, substring or whole text**

Log tooling for Claude Managed Agents (beta, header `managed-agents-2026-04-01`) needs different string tests for different errors from a `limited` cloud sandbox, one with restricted network access. This partial function takes a status and message text.

```typescript
const P = "Requests sent from a sandbox with restricted network access are not allowed to ";

function describe(status: number, msg: string): string {
  if (status === 400) {
    if (msg.includes("cannot be redeemed from a sandbox with restricted network access; retry without it"))
      return "fallback credit";
    if (msg.startsWith(P + "use this endpoint.")) return "other 400 call";
  }
  if (status === 403) {
    if (msg.startsWith("The organization that sent this request is not allowed from this sandbox."))
      return "vault: key owner";
    if (msg.startsWith("This credential's organization is not allowed from this sandbox or network."))
      return "memory: key owner";
    if (msg.startsWith(P + "use this endpoint.")) return "vault create or update";
    if (msg.startsWith(P + "set")) return "credential auth";
    if (msg === "Access restricted by network policy. Contact IT Administrator.")
      return "other 403 call";
  }
  return "unclassified";
}
```

The fallback credit test uses `includes` because the message contains that phrase rather than necessarily beginning with it. It marks a Messages API request that tried to redeem a fallback credit. Best-effort mode never produces this 400, and in that mode a retry lacking an appended assistant message runs at the normal price.

The two "key owner" labels mean that another organization owns the API key. The first applies to vault or vault credential requests, the second to memory store, memory, or memory version requests.

"Vault create or update" covers requests that create or update a vault or vault credential. "Credential auth" covers vault credential requests refused for what they set in `auth` (`Auth` in C# and Go).

Both "other" labels are the generic messages for restricted calls with no specific wording. Moving the call out of the sandbox is the fix for every label, and the fallback credit error also allows a retry without the credit.